**Q: Hostinger Horizons: what is it, and who's it for?**

Hostinger Horizons is an AI-powered website and web app builder that the web services company Hostinger launched in partnership with Anthropic. It takes natural language prompts, meaning plain descriptions written in everyday words, and turns them into fully functional online presences. The intended audience is less-technical users such as entrepreneurs and business owners. Someone describes a functional idea, for example a fitness tracker or a specialized tool for their business, and Horizons creates an actual, working application customized to that person's specific needs.